# `Your organization's policy could not be read, so this session cannot run a turn.`

With this message, Claude Code says that it failed to read the policy your organization has set, and that the current session can't run a turn as a result. The step to take is to send the error to your administrator. Because the CLI, the Desktop app and cloud sessions all wrap the same Claude Code CLI, the advice holds on each of those surfaces.